The `deletion_protection` setting on a resource block determines whether the Anthropic Terraform provider (beta) lets `terraform destroy` finish. It defaults to on, and while it is on, the destroy stops with an error. Teardown therefore has two steps. Add `deletion_protection = false` to each resource block and apply that change, then destroy:

```bash
# after adding deletion_protection = false to each resource block
terraform apply
terraform destroy
```

The result depends on the resource type. An `anthropic_beta_environment`, the container where a Claude Managed Agents agent's tools run, is deleted. An `anthropic_beta_agent` is archived.